**Worked example: reviewing fast mode code after the Claude Opus 5.5 change**

Suppose a team's application calls Claude Opus 5.5, Claude Opus 5 and Claude Opus 4.8 with fast mode, an Anthropic API feature, and every request carries the beta header `fast-mode-2026-02-01`. Anthropic has announced that fast mode left research preview for Claude Opus 5.5, and the team wants to know what to edit.

1. **Requests to Claude Opus 5.5.** The header is now optional, because the research preview is over for this model. The team can remove `fast-mode-2026-02-01` from these calls or leave it, and Anthropic says nothing breaks if the code still sends it.

2. **Requests to Claude Opus 5 and Claude Opus 4.8.** Here the header stays. As of that announcement, fast mode remained a research preview on both models. If one shared function adds the header to all calls, deleting it outright would strip it from the two models that still need it.

3. **A deployment on Microsoft Foundry.** The team also uses Claude in Microsoft Foundry. Fast mode for Claude Opus 5.5 arrived there with this change, for deployments hosted on Azure, so the team checks that its deployment is Azure-hosted.

4. **Names to recognize.** Anthropic's changelog illustration shows a Foundry JSON body that uses `claude-opus-5-5-fast`. It also shows Python code for Opus 5.5 with this setting:

```python
speed="fast"
```

After the review, the team sends the header on Claude Opus 5 and Claude Opus 4.8 calls and treats its removal from Claude Opus 5.5 calls as optional cleanup.